Some Claude features and model capabilities can be used while they are still experimental, ahead of their arrival in the standard API. A request reaches them by including a beta header. Fast mode, which speeds up output token generation, supplies an example: on Claude Opus 5 it is a research preview, and Messages API requests to that model enable it with `speed: "fast"` together with the beta header `fast-mode-2026-02-01`.